For Science lessons, the `k12-lesson-plan-creation` skill in Anthropic's k12-teacher-skills repository lists three Learning Commons Knowledge Graph tools as available: `find_standard_statement`, `find_curriculum_lessons` and `find_materials_for_lesson`. It also names two tools that Claude should not call for science, `find_learning_components_from_standard` and `find_standards_progression_from_standard`, because neither returns data for science standards.